**Getting a batch's output as a `.jsonl` stream**

The results of a Message Batch in the Claude API's beta Message Batches API are delivered in `.jsonl` format, and the file is streamed to the caller. Fetching them takes a GET request to a path built from the batch's ID followed by `/results`. That operation is named "Retrieve Message Batch results":

```
GET /v1/messages/batches/{message_batch_id}/results
```